After a Claude dashboard has been sent to Perplexity and rebuilt in a new thread, three things can be done from the Claude side: reading the status and messages of that thread, seeing which files Perplexity Computer produced, and obtaining links to download them. These abilities come from the Perplexity Computer plugin in the Claude marketplace.